`limit` is an optional query parameter of List Files (`GET /v1/files`) in the Claude API's beta Files API. It sets how many file metadata objects come back on each page. The default is `20`, the minimum is `1` and the maximum is `1000`. It cannot be combined with the `ids[]` parameter. This request asks for pages of 100 items:

```bash
curl "https://api.anthropic.com/v1/files?limit=100" \
    -H 'anthropic-version: 2026-10-21' \
    -H "Authorization: Bearer $ANTHROPIC_API_KEY"
```